To keep half-finished work away from agronomists during harvest, a crop-science company simply disables its upload job. The developers would rather keep uploading the field-report plugin while staff stay on today's build.

Pinning does this in the Claude Enterprise Plugins API. Send the version that is currently served back to `POST /v1/organizations/plugins/{plugin_id}` (scope `write:plugins`, organization-owned plugins). In Python:

```python
client = anthropic.Anthropic()
plugin_id = "plugin_01Hq3vX8kZcN2mB7pR4tY9wL"

current = client.organization.plugins.retrieve(plugin_id)
client.organization.plugins.update(
    plugin_id, served_version_id=current.served_version_id
)
```

An unpinned plugin now shows `served_version_pinned: true`, and later uploads are stored without being served automatically. The pin outlasts the harvest, because it cannot be undone in the API or in claude.ai.

On a plugin that is already pinned with no version waiting, this request changes no field, records no event and does not check the version's scan. It still sets the pin through the API, which no field shows.